**Q: We watch our own bucket for Safety Cases. Will that catch the ones for a customer who brought their own key and bucket?**

It won't. A Safety Case is what appears when automated review under Enterprise Frontier Safeguards (EFS, beta) finds possible misuse. On Claude Models on Google Cloud (Google managed), cases for end customers who use your bucket land in `gs://YOUR_BUCKET/review-cases/`. Once an end customer holds their own key and bucket, set on their user profile with the beta data controls API, that customer's Safety Cases go to their bucket. The Safety Cases API isn't available on this platform. Your Anthropic account team provides the full steps for the customer-held arrangement, so ask them first.